**Q: We deploy on both Google Cloud and Microsoft Foundry. Do I need two separate model allowlists for programmatic tool calling?**

One list covers both, provided you use Claude Models on Google Cloud (Anthropic managed) and Microsoft Foundry (hosted on Anthropic). Programmatic tool calling lets Claude run your tools from code in the code execution container, and both platforms offer it through the Messages API on the same models:

| Family | Versions |
| --- | --- |
| Claude Fable | 5.2, 5.1, 5 |
| Claude Mythos | 5.2, 5.1, 5 |
| Claude Opus | 5.6, 5.5, 5, 4.8, 4.7, 4.6, 4.5 |
| Claude Sonnet | 5.6, 5.5, 5, 4.6 |
| Claude Haiku | 5.5 |

Leave Claude Mythos Preview off the allowlist, since neither platform lists it for this feature.